Logs from a sports-statistics bot show one helper that never manages to open a page. It still has its page-reading tool, yet each attempt ends in `url_not_allowed`. The lead agent permits only `league.example.com`, and the helper permits only `stats.example.org`.

This is how multiagent sessions on Claude Managed Agents treat disjoint lists. The `allowed_domains` of the coordinator (the lead agent) and of a roster agent (the helper) intersect, and these two share no host. The web tool is not removed: it stays available, every call fails with `url_not_allowed`, and the tool description tells the model about the situation.

A roster agent's allow-list should sit inside the coordinator's. Here the coordinator's `web_fetch` entry needs both hosts, and the helper can keep its single one:

```json
{ "type": "web_fetch", "name": "web_fetch", "enabled": true,
  "allowed_domains": ["league.example.com", "stats.example.org"] }
```